Planning popup targeting, accessibility checks and A/B tests is part of what one Claude marketplace plugin is listed as doing, in addition to designing popups and writing their copy. The plugin that covers this planning work is Popups Design & Copy - Automations.app.